**Version pinning of the Agent SDK's Claude Code binary**

The Claude Code binary bundled with the Claude Agent SDK is pinned to the SDK package version. Updating the SDK package is therefore how you update the `claude` CLI that the SDK spawns. Patch releases can include breaking changes, so review the changelog of the TypeScript SDK or the Python SDK, whichever you use, before each update.